The lookback limit in Claude API prompt caching stops a `cache_control` breakpoint from finding a cache entry more than 20 positions behind it, and the resulting miss is silent. Two placements work around the limit in long turns. One adds an intermediate breakpoint roughly every 15 positions as the turn grows. The other puts the marker on a block that sits within 20 positions of the last block cached in the previous turn.